Legal work differs from one role to another, so Anthropic's legal industry release organized its Claude plugins by role and shipped 12 of them. Nine carry a practice name followed by "Legal": Commercial, Corporate, Employment, Privacy, Product, Regulatory, AI Governance, IP and Litigation. The remaining three are Law Student, Legal Clinic and Legal Builder Hub. Anthropic calls the set its practice-area plugins, and the place to download them is the Legal Marketplace.